**Keeping Claude away from a key folder**

An infrastructure lead wants Claude to stay out of `/srv/keys` when his team runs Claude Desktop Code sessions on a mix of macOS and Windows machines. Until now, he has simply asked engineers not to point Claude there.

He can add a `Read(…)` rule, which denies reads of a path, to Claude Desktop's `disabledBuiltinTools` key:

```
Read(//srv/keys/**)
```

The rule applies to Claude's file tools, but only in part to shell commands. Where the sandbox that Claude Desktop turns on is running, the rule hides a folder that it lists by its full path, as this example does. Elsewhere, some commands read a denied file without a prompt. That includes his Windows devices, where Claude Code doesn't sandbox shell commands. Files that must stay secret belong where the user's OS account can't read them.